Ken's plant identification app sends photos to Claude and asks for schema-shaped results. He's about to add backup models for declined requests and assumes they only matter once a refusal happens.

They matter earlier. In `ClaudeForFoundationModels`, the beta Swift package for Apple's Foundation Models framework (OS 27 betas), a model named in `fallbacks:` can narrow what the model offers. A schema or an image needs every model in the chain to support it, and sampling parameters are sent only when every model accepts them. Ken should therefore pick fallbacks that support both image input and structured output.

Thinking and effort adapt per model. Each fallback gets the thinking and effort it accepts, the same way the requested model does. If Ken pins a level with `fixedEffort:` on `ClaudeLanguageModel`, each fallback gets the closest level it accepts.